**`isClaudeCodeForDesktopEnabled`**

`isClaudeCodeForDesktopEnabled` is a boolean key in the managed configuration of Claude Desktop on 3P (third-party). Shown in the app as "Allow Code", it enables Code, the surface where Claude writes and runs code. Its default value is `true`, so Code is enabled unless an administrator changes the key. Support for it began with version 1.2581.0.